Amazon Bedrock's integration with Amazon Web Services (AWS) infrastructure proved particularly valuable as LaunchNotes scaled, according to Anthropic's LaunchNotes case study. CEO Tyler Davis said, "Bedrock has enabled deeper integrations with our database and search infrastructure allowing us to scale real-time updates more efficiently." He also said, "Cross-region inference has allowed us to maintain true high availability." LaunchNotes uses Bedrock to access Claude.